**Format of the `suspicious` field**

*Is `suspicious` in a hill-climbing round's `summary.json` a true/false flag? My Claude app's LLM judge gave v4 a leap I can't account for.*

It's a string, one line long, stating the concern:

```json
{
  "suspicious": "Jump too large for this edit; judge may be rewarding the new formatting"
}
```

Add it to that round's `summary.json` when a model-as-judge score rises by more than the change could plausibly explain. Stored there, the doubt stays attached to the variant, and the full report viewer displays it as a warning badge. The field records the concern and doesn't settle it, so still spot-check a handful of outputs by hand to see whether the judge is rewarding a surface pattern.